When the Code tab of the Claude desktop app lacks a capability that a project calls for, it can be extended by installing something new. Additional skills (reusable prompts), agents, and MCP servers are among the things that can be added to Claude Code Desktop this way, and the list does not end there. The installable add-ons that deliver these capabilities are called plugins.